The promotion policy, the tiered path that sets human review depth in Anthropic's guide "How to prepare for AI-driven code modernization projects," should reflect where a project sits between speed and review depth. A modernization racing to a hard deadline, such as a runtime losing support, needs a faster policy with lighter human review and an explicit agreement to accept more risk per change. One on a longer timeline can afford deeper human review and a slower cutover. The guide says the position is worth locking in before the work starts.